Wanting to try two database designs, Ines copied a conversation, opened the copy, and immediately copied it again. The confirmation looked normal, but the second copy was empty.

She was using `/fork` in Claude Code, which copies a conversation into a new session. Before v2.1.246, running `/fork` in a session that itself started as a copy, before sending it a new prompt, started the new copy with an empty conversation. Backgrounding such a session with `←` or `/background` lost the conversation the same way.

Claude Code v2.1.246 fixed `/fork` to copy the full conversation in these cases: a `/fork` copy you attached to, a session reattached after `←` or `/background` moved it to the background, or one started with `claude --resume <id> --fork-session`. On v2.1.246 or later, Ines can fork the fresh copy without prompting it first.